What ships, and the architecture, are matters that the team keeps under Anthropic's operating model for an investment firm's technical function. Alert triage, code review, tests and migrations are the items handed to Claude. Anthropic describes this split in its guide "The AI investment firm" for the back-office seat named engineering, data, and security.